# Migrating an MCP entry from a vault credential to an agent token

Suppose an agent on a self-hosted Claude Managed Agents server reaches its `tickets` MCP server with a vault credential, and you want the gateway to recognize the agent itself through an agent identity token, a short-lived signed JWT. Have the gateway accept the agent's tokens first, or its calls can fail.

**Starting state.** The entry has neither token field, and the vault credential travels in `Authorization`.

**If the gateway still needs the credential,** add `agent_token_header`. `Authorization` keeps carrying the vault credential, and the token arrives in `Agent-Identity-Token` with no `Bearer` prefix.

```yaml
mcp_servers:
  - type: url
    name: tickets
    url: https://mcp-gateway.example.com/tickets
    agent_token_header:
      audience: https://mcp-gateway.example.com
```

**If the token alone is enough,** use `auth` in its place. The token then goes out as `Authorization: Bearer <token>` instead of a vault credential.

```yaml
mcp_servers:
  - type: url
    name: tickets
    url: https://mcp-gateway.example.com/tickets
    auth:
      type: agent_token
      audience: https://mcp-gateway.example.com
```

**Making the change from code.** Neither field exists in the SDK. Attach it to the entry as an extra field, or send plain JSON. Where your language's SDK documents extra fields only at the top level of a request, supply the whole `mcp_servers` list as the extra field, with the token field inside the entry.

**Cutting the agent off later.** Remove the entry from the agent or archive the agent, and the server sends no more of its tokens. Those already delivered stay usable until `exp`, at most 5 minutes by default, so whoever holds one can still act as the agent at that audience until then.